**I work in genomics. Can the PubMed connector in Claude get me from a paper to the genes and sequences behind it, or is it strictly articles?**

Its main sources are PubMed and PubMed Central, but it reaches further when you ask for connections. Claude can find related articles across NCBI databases, and it can discover related data in other NCBI databases such as Gene, Protein and Nucleotide. Prompts like these work:

- "Find genes associated with this article"
- "Show me protein sequences referenced in this paper"
- "Are there any nucleotide sequences linked to this study?"

For related literature, try "Find similar studies to this one."